Out of habit from container entrypoints, Lucía ends her scripts with `exec`. As a contractor setting up cloud coding sessions on a client's servers, she added a safeguard so that failures get retried, yet a failure in the final command still blocks the session.

Her script is a shell `spawn-runner` hook, which the orchestrator runs to start runners on demand in Claude Code self-hosted environments (public beta on Team and Enterprise plans). The safeguard converts failing statuses into exit 1, which is retryable, where 2 or higher would block the session:

```bash
set -e
PERMANENT=; permanent() { printf '%s\n' "$*" >&2; PERMANENT=1; exit 2; }
trap 'rc=$?; [ "$rc" -eq 0 ] || [ -n "${PERMANENT:-}" ] || exit 1' EXIT
```

Because `exec` replaces the shell, the trap doesn't run. Lucía should remove `exec` from the start of the hook's last command and run the command normally.